A quick personal tool or prototype can run as an MCP script started with `npx` or `uvx`, but giving it to others is painful. Each user must have the correct runtime, updates cannot be pushed out, and Claude Code plugins are the sole channel for distributing it. For these reasons Anthropic's `build-mcp-server` skill instructs Claude to treat the option as a stepping stone only, and to build it for an insistent user while pointing out the route to MCPB, which packages the server with its runtime. The skill calls this deployment model local stdio.